**Q: We're on the Anthropic-managed version of Claude on Google Cloud. Where do our project and workspace go in a Messages API call?**

Both go in the URL path. The Google Cloud (Anthropic managed) example for the beta Create a Message endpoint uses this address:

```
https://claude.googleapis.com/v1/projects/$ANTHROPIC_GOOGLE_CLOUD_PROJECT/locations/global/workspaces/$ANTHROPIC_GOOGLE_CLOUD_WORKSPACE_ID/invoke/v1/messages
```

The host is `claude.googleapis.com`. Your Google Cloud project follows `projects/`, the location segment is `global`, and the workspace ID follows `workspaces/`. The path ends in `/invoke/v1/messages`. The example reads the two values from the variables `$ANTHROPIC_GOOGLE_CLOUD_PROJECT` and `$ANTHROPIC_GOOGLE_CLOUD_WORKSPACE_ID`. It sends no `anthropic-workspace-id` header, whereas the Claude Platform on AWS example passes its workspace ID that way.